**True or false: Anthropic's Terminal-Bench 3 cost runs on Claude Managed Agents**

Terminal-Bench is a public benchmark for terminal agents. Anthropic ran it on August 27 to 28, 2026 to measure cost per task. Judge each statement before reading the answer.

**1. The agents used the built-in tools of Claude Managed Agents.**
False. Two custom tools, a shell and a file editor that the evaluation harness ran in each task's own container, replaced the built-in ones.

**2. The scores can be placed beside the public leaderboard.**
False. The runs covered the 74 tasks of Terminal-Bench version 3.0 and are not comparable with the public Terminal-Bench leaderboard. They also cannot be compared with the Terminal-Bench 4.0 results in the Claude Opus 5.5 system card, which came from Claude Code at `max` effort.

**3. A 6-point gap between two single runs could be noise.**
True. Single runs swing by 5 to 11 points. Reported scores are raw pass rates over 148 attempts per model, from two runs.

**4. Three Opus models landed in the same spending range.**
True. Claude Opus 4.7, Claude Opus 4.8, and Claude Opus 5 each spent $8 to $15 USD per task at list prices, priced with the 5-minute prompt cache lifetime.

**5. No attempt ran into an output cap.**
False. Claude Opus 4.7 ended 11 of its 148 attempts at its output cap.

**6. These runs share an effort level with Claude Fable 5.2's Messages API default.**
True. The Terminal-Bench 3 runs used `high` effort, and `high` is also the default for Claude Fable 5.2 on the Messages API. The two facts are separate: one is a test setting on Claude Managed Agents, and the other is one model's default on the Messages API.